A platform engineer named Tomás is about to build a fresh spending dashboard for his company's Claude Enterprise organization. He finds an old script from a colleague that lists spending per person, and he plans to copy its API call into the new project.

That script calls `GET /v1/organizations/analytics/user_cost_report`, the Get Per-User Cost endpoint. It belongs to the legacy Claude Enterprise usage and cost reports, so it is the wrong base for new work. Anthropic directs new integrations to `GET /v1/organizations/analytics/cost`, which is part of the Usage and Cost Analytics API, and Tomás should build his dashboard on that endpoint.

For the colleague's script, which is an existing integration, Anthropic provides a guide titled "Migrate from the Claude Enterprise usage and cost reports" that covers the move. The legacy endpoint is available to Claude Enterprise organizations and needs an API key with the `read:analytics` scope.